**Questions and Answers: Organizing Tests and Checking Accessibility with BrowserStack for Claude**

*Where does a tester work when using the BrowserStack plugin?*
In the AI tool they already use. The plugin's Claude marketplace listing says it connects the BrowserStack Test Platform to IDEs (code editors), LLMs (large language models), or agentic workflows. The listing claims this cuts down on context switching, since project context is kept together and actions are triggered straight from the IDE or LLM.

*Which tools help set up and record tests?*
For structure, the plugin provides createProjectOrFolder and listFolders. For test cases, it has createTestCase, listTestCases, listTestCaseTemplates, and listTestIds. Runs and outcomes are covered by createTestRun and addTestResult. There is also a tool named createLCASteps.

*What about test plans?*
Three tools relate to plans: getTestPlan, getSubTestPlan, and listSubTestPlans.

*Does the plugin handle accessibility testing?*
The listing includes running accessibility checks among the things a plain English prompt can do. Four tools carry accessibility in their names. fetchAccessibilityIssues retrieves issues, accessibilityExpert is a separate accessibility tool, and createAccessibilityAuthConfig and getAccessibilityAuthConfig create and retrieve an accessibility authentication configuration.

*Can these be combined in one session?*
The listing presents test management and accessibility tools as part of the same plugin, so a tester working from an IDE or LLM has both sets available through a single connection to BrowserStack.